**Fast mode on Opus 4.8 (Claude Code 2.1.154)**

Fast mode on Claude Opus 4.8 became available in Claude Code 2.1.154 at what the changelog called a fraction of its previous cost: 2x the standard rate for 2.5x the speed. That release also deprecated the environment variable `CLAUDE_CODE_OPUS_4_6_FAST_MODE_OVERRIDE`, with removal set for 06/01. Users who still wanted fast mode on Opus 4.6 were told to switch models and then turn it on:

```
/model claude-opus-4-6[1m]
/fast on
```